**If I move my Claude Message Batch script from the Claude API to AWS or Google Cloud, do I need to restructure the JSON payload?**

The Create a Message Batch examples use one identical body on the Claude API, Claude Platform on AWS and Google Cloud (Anthropic managed):

```json
{
  "requests": [
    {
      "custom_id": "my-custom-id-1",
      "params": {
        "max_tokens": 1024,
        "messages": [{"content": "Hello, world", "role": "user"}],
        "model": "claude-opus-5-5"
      }
    }
  ]
}
```

The top-level `requests` array holds one object per Message you want created. Each object has a `custom_id`, your own unique label for matching results later, and `params`, the Messages API parameters for that request. The changes between the three examples sit outside the payload, in the endpoint URL, the credentials and the way the workspace is named.